**Is the MCP SEP queue first come, first served?**

No. Under SEP-3398, the Model Context Protocol release cycle proposal accepted on 2026-10-14, release managers order each Core Maintainer meeting agenda like this:

1. Ready formal reviews go ahead of pre-reviews, the optional early-guidance discussions.
2. Inside each of those two categories, proposals aligned with the roadmap come first.
3. After that, readiness date decides, oldest first.

An older proposal can thus sit behind a newer one in the same category that is roadmap-aligned. When release managers make a scheduling exception, the reason is recorded in the queue. Being in the queue guarantees neither review time nor inclusion in a release.